**I changed a setting in our MDM profile, but Claude Desktop is still behaving the old way. I assumed config changes applied live. What am I missing?**

They don't apply live. Claude Desktop on third-party (3P), the mode you set up through **Developer → Configure Third-Party Inference…** or a managed profile, applies a device's configuration at launch. After any change, fully quit the app and reopen it.

A running app can notice a changed managed configuration on its own at a periodic re-check (Claude Desktop 1.46388.1 or later), but for most settings that leads to a restart prompt. If you want the new value in effect now, quitting completely and reopening is the direct route.